Listing known risks and benefits is followed by an argument about them. The protocol explains why participants need to be exposed to risk at all, summarizes how the design of the study kept that risk down, and offers a justification setting the risks of participation against the value of the information the trial would produce. In the clinical-trial-protocol skill's FDA clinical protocol template, kept in the anthropics/healthcare repository, that argument is Section 2.3.3, Assessment of Potential Risks and Benefits.